**One key for several linked organizations?**

*We run a parent organization with a few linked ones. My Compliance Access Key was made for just one of them. Surely it can read Security posture results for the siblings too?*

It can't. On the Compliance API endpoint `/v1/compliance/organizations/{organization_id}/security_posture`, a key for a single organization can name only that organization in the path. Reading the siblings with one key takes a key for the parent organization, which can name any linked organization.

Coverage is only half of the requirement. The Compliance Access Key must also hold one of two scopes: `read:compliance_org_data` or `read:org_audit`. Either is enough. Before you call, check both things: that the key covers the organization in the URL, and that it carries at least one of those scopes.